General control of a desktop and any application on it is what computer use provides. Work confined to a web browser can use something narrower: web-specific actions, targeting by element reference as well as coordinates, and DOM-aware features like page reading and form manipulation. Those additions distinguish the Browser Automation Demo (`browser-use-demo`) from the computer use demo in Anthropic's claude-quickstarts repository, although the two have many capabilities in common.